**Forks branch the conversation, not the files**

Forking a Claude Agent SDK session, which copies its history into a new session, branches only the conversation. The filesystem is not branched. When the agent in a fork edits a file, the edit is real, and any session working in that same directory sees it, including the original session the fork came from. For branching and reverting file changes, the SDK feature to use is file checkpointing, which snapshots and reverts changes the agent made to files.